Indexed under your key, or not indexed at all: these are two outcomes for content in a Claude Enterprise organization once its customer-managed encryption key (CMEK) is in effect. The unindexed group can be searched by title only, and it consists of Cowork sessions in the cloud, including scheduled tasks' cloud runs. The indexed group holds content added or updated after the key took effect, which can be as much as a day after it was added. Chats and project files make up that group.